# Engine preview versus fallback count in TRES Finance rollup review

Check 1 of the `tres-rollup-review` skill (TRES Finance plugin for Claude Code) is the exact-impact check, the core of every review, and it is always run. It can obtain the match count for a rollup rule in two ways, depending on what the organization's TRES Finance MCP schema offers. Claude confirms whether the preview query is present with `validate_query` or `introspect`.

| | Engine preview | Fallback count |
|---|---|---|
| Query | `subTransactionRollupRulePreview` | a single `subTransaction(... excludeRollups: true ...)` |
| When used | the normal route | only if the preview is missing from the org's schema |
| Filters | applied server-side by the engine's real `query_sub_transactions` | all of the rule's filters written into the query |
| Fields selected | `subTransactionCount`, `transactionCount` | `totalCount` only |
| Already-rolled-up sub-transactions | excluded | excluded |
| Current incomplete period and buffer tail | excluded | not excluded |

The preview accepts four arguments: `rule: RollupRuleInputType!`, `startDate: Date`, `endDate: Date` and `interval: Interval`. Of its two result fields, `transactionCount` gives the distinct parent-transaction count. Because the engine applies the filters itself, this route is the ground truth and spares Claude from reconstructing filters manually. Its number reflects what the rule would roll up on its next run, not every match in history, since the incomplete period, the unsynced/buffer tail and earlier rollups are all removed.

The fallback is slightly less precise, for the reason shown in the last row of the table. When it is used, the skill instructs Claude to state that limitation alongside the number and to keep the `~` prefix on it.